**`inline-tools-2026-09-15`**

`inline-tools-2026-09-15` is a Claude API beta that provides an append-only form, one that leaves already-sent content unchanged, for three tool situations: tools learned mid-session, same-name tool changes, and connectors that re-list their tools. It is relevant under preserved thinking on models such as Claude Fable 5.2 and Claude Sonnet 5.5, where each thinking block's `signature` records the set of `tools` that was present when the block was produced. Check platform availability before relying on it.